**Q: My stop string works, but I'm left with a dangling comma and space at the end of Claude's list. Do I have to strip that myself?**

You can avoid it by making the stop sequence more precise. Strings in `stop_sequences` end Claude's response when generated and are excluded from the output, so including the separator in the string removes it too. The Claude Academy course on Claude with Google Cloud's Vertex AI compares both versions for the prompt "Count from 1 to 10", using its Python `chat` helper, which forwards the list to `client.messages.create`:

```python
chat(messages, stop_sequences=["5"])    # "1, 2, 3, 4, "
chat(messages, stop_sequences=[", 5"])  # "1, 2, 3, 4"
```

Stopping on `", 5"` gives the cleaner result, with no trailing comma or space.